Many agency teams had held back from trusting AI with client-facing work, since an incorrect figure in a client report leads someone to spend real budget on it. That expense shaped how one marketing data company evaluated AI models. In each round of model testing, accuracy and consistency came first for Supermetrics, which went on to invest most heavily in Claude, as Anthropic's customer case study on the company recounts.